Governed access is the permission behavior of Claude's Databricks connector. It applies when a user signs in with their own Databricks account. In that case, Claude can access only the data and execute only the functions that this account is permitted to use in Unity Catalog. A table or function that the user's account has no permission for in Unity Catalog stays out of Claude's reach as well.